**Q: What exactly is a subagent, in the sense the claude-code-setup plugin uses the word?**

The claude-code-setup plugin lives in Anthropic's claude-plugins-official repository on GitHub and contains a skill called claude-automation-recommender, which scans a codebase and suggests Claude Code automations. One of that skill's reference files, `subagent-templates.md`, defines subagents as specialized Claude instances that run in parallel. Each one has its own context window and its own tool access. The file calls them ideal for focused work of three kinds: reviews, analysis and generation tasks. A security review of a codebase and the writing of new tests are two jobs it offers templates for.